An oral historian recorded each interview from two angles, and she expects to search the written record of what was said and fix misheard place names. She wants to know whether a video plugin for Claude has anything for either need. The Eddie AI plugin's listed tools include two for multicam footage, which is footage shot on more than one camera: `create_multicam_group` and `assign_media_to_multicam_group`. Two others concern transcripts: `find_transcript_segments` and `correct_transcript`. The listing in the Claude marketplace also says that multicam is synced and that Claude reads the transcripts and checks the shots. She would begin by uploading her footage to Eddie and giving Claude the project link, then ask for what she needs.